Femi, a mobile developer, is trimming the permissions block of his workflow to the ones he recognizes. One line about an ID token looks unfamiliar, and he is about to delete it from the job that signs in to Anthropic without a stored key.

That line has to stay. A Claude Code Action workflow using Workload Identity Federation must grant `id-token: write`, because the action needs it to fetch the GitHub OIDC token that it exchanges for a short-lived Anthropic access token. The default GitHub App authentication path already requires this permission too. The example job in the action's setup guide grants it alongside three others:

```yaml
jobs:
  claude-response:
    runs-on: ubuntu-latest
    permissions:
      contents: write
      pull-requests: write
      issues: write
      id-token: write # required: used to fetch the GitHub OIDC token
```

Femi keeps `id-token: write` in place.